Developers used to marking cache breakpoints with `cache_control` on content blocks should expect something different when caching the transcript read by an advisor model, the model that an executor consults through the Claude Messages API's beta advisor tool. Boundary placement there is left to the server, and you only choose to enable caching and with which `ttl`. The control is the tool's `caching` parameter, for example `{"type": "ephemeral", "ttl": "1h"}`, which marks no position.